**Q: I keep a lot of meeting recordings in Speak AI. Is there a Claude plugin that can work with them, or would I have to copy transcripts over by hand?**

There is one. The Claude plugin marketplace on claude.com lists a plugin called Speak AI, and its maker is the company Speak AI itself. It works through MCP and, according to its listing, covers five kinds of tasks: searching transcripts, summarizing meetings, extracting quotes, creating clips, and managing Speak AI media. With it you could look through your transcripts for a topic, get a summary of a particular meeting, pull out the quotes you want to reuse, or cut a clip.